**From a reordered list back to the search**

A list of the most relevant documents, reordered by Claude, is the last output of a five-stage pipeline. Claude produces it in response to a specific prompt sent by a re-ranker function. That function receives the merged results, which come from combining the output of a vector index and a BM25 index, and those outputs come from an ordinary hybrid search. Search, merge, hand off to the re-ranker, prompt Claude, receive the new order: Claude Academy's "Claude with Amazon Bedrock" course teaches this sequence as LLM-based re-ranking.